AgentMail's listing in the Claude marketplace claims that the product makes email "a first-class communication and identity channel for agents." It names three things this lets an AI agent do: sign up for services, coordinate with people, and talk to other agents. The claim follows from the listing's description of AgentMail as giving each agent its own inbox and supporting two-way conversation rather than one-way notifications.